The Zoom Team Chat API handles user-level messaging: messages go out as a real authenticated user. For this API, the Zoom plugin's `build-zoom-team-chat-app` skill (in Anthropic's `knowledge-work-plugins` repository) sets out a six-item getting-started checklist:

1. Read the API Selection Guide.
2. Complete Environment Setup.
3. Obtain the Client ID and Client Secret.
4. Add the required scopes.
5. Implement the OAuth flow.
6. Send a first message.

The API Selection Guide is the skill's document for choosing between the Team Chat API and the Chatbot API.